`MaxTokens` set to `128000` requests long output from the Claude API in the Anthropic C# SDK. The request goes through `client.Messages`, the non-beta path, and is sent by way of streaming. Claude 4+ models offer 128k output natively, so those two choices, the token limit and the streaming path, are what the code has to supply.

```csharp
// on the MessageCreateParams for client.Messages, sent via streaming
MaxTokens = 128000,
```